**gcloud commands to create the key for Claude CMEK?**

A Google Cloud KMS key for Claude's customer-managed encryption keys (CMEK) lives in a key ring. Create one, or skip this command to reuse a ring you have:

```bash
gcloud kms keyrings create <your-keyring-name> \
  --project=<your-project-id> \
  --location=<region>
```

Then create the key:

```bash
gcloud kms keys create <your-key-name> \
  --project=<your-project-id> \
  --location=<region> \
  --keyring=<your-keyring-name> \
  --purpose=encryption \
  --protection-level=hsm \
  --labels=anthropic-org-<ORGANIZATION_UUID>=true
```

Replace `<region>` with the key's location, such as `us-east5`, and `<ORGANIZATION_UUID>` with your Anthropic organization ID in lowercase, without the `org_` prefix. Omitting `--protection-level=hsm` gives software protection, although Anthropic strongly recommends HSM.